Rafael is moving a customer-support app onto a different Anthropic Workspace, and before he changes anything he wants to know whether its inference requests must carry something extra there.

They must if the Workspace has a user profile attached: every inference request through such a Workspace has to name that profile. To find out, he can read `user_profile_id` from the `anthropic_workspaces` data source in the Anthropic Terraform provider. This read-only string on each entry in `items` is the ID of the user profile attached to the Workspace, or null if it has none.

```hcl
data "anthropic_workspaces" "all" {}

output "profiles" {
  value = { for w in data.anthropic_workspaces.all.items : w.name => w.user_profile_id }
}
```

A non-null value for the target Workspace is the profile that Rafael's app must name in each request.